If a vendor's terms declare AI outputs final while the buyer's AI policy demands human review for certain use cases, the buyer's own workflow has to supply the human step. The vendor terms are not the place to impose it. That guidance comes from the list of common policy conflicts in `/vendor-ai-review`, the skill in the ai-governance-legal plugin of anthropics/claude-for-legal that has Claude check vendor AI terms against a team's policy commitments.